Pinned at the top of a bakery chain's #wholesale Slack channel is a note about order cutoffs, and staff copy it into their messages whenever they ask Claude for help.

The note belongs in `instructions`, the Claude Tag API setting for standing guidance that Claude reads in every session. The API is in beta and limited to Claude Enterprise organizations. The setting is `Instructions` in C# and Go, and **Channel instructions** on the channel's page in claude.ai.

```json
{"settings": {"instructions": "Wholesale orders close at 2 pm for next-day delivery."}}
```

The limit is 8,192 characters, counted after leading and trailing white space is trimmed. One similar label can mislead: the field named just **Instructions** in claude.ai holds a Bundle's instructions, which are separate and aren't among the six Claude Tag settings.